Nadia has been inventing her own message format so that an AI application can talk to her clinic-scheduling program. She has drafted fields for requests, replies and version numbers, and the list keeps growing.

The data layer of the Model Context Protocol (MCP) covers this ground. It implements an exchange protocol based on JSON-RPC 2.0 that defines both the structure and the semantics of messages between MCP clients, which obtain context for an AI application, and MCP servers, which provide it. The layer includes capability and version discovery along with core primitives such as tools, resources, prompts and notifications. Nadia can drop her custom format, build the scheduling program as an MCP server, and express what it offers through those primitives, using the MCP SDK for her language to handle implementation.